**Where a client puts its identity provider token**

A client holding an OpenID Connect (OIDC) token can call any route of a self-hosted Claude Managed Agents server that accepts the server API key, provided single sign-on is set up. The server records each such request with the caller's subject (`sub=`), the issuer's `name`, and the marker `auth=oidc`, which makes it possible to check sign-in after a restart. The client sends the token as `Authorization: Bearer <token>`.